A small iOS studio runs its session runner directly on a Mac, with no container or image build. Yuki, who looks after the machine, registered a tool server from her own login while the runner was up, and new sessions didn't see it.

Claude Code self-hosted environments, in public beta on Team and Enterprise plans, execute cloud sessions through that runner process. When the runner is a bare process, MCP servers are added on the host in two steps. First, run the command as the runner's user, with the required `--scope user` flag:

```bash
claude mcp add --scope user sidecar -- /usr/local/bin/mcp-sidecar
```

Second, restart the runner. It reads host config only once, at startup, so a server added afterward stays invisible to sessions until the restart. Yuki had missed both points: she used her own account and left the runner running.